Emoji are allowed on a child's handout even though the Design type, from which the lesson's canvas is created, has a "never emoji" rule, because that rule concerns icons in polished design work. Picture cues, color and illustration are welcome too. The aim is a warm, visual page that shows at once what to do first, with large friendly type for young readers, open writing room and the rule or big idea in a place of honor. Key words get a home-language gloss if the teacher named a language. This guidance is in `rendering/claude-artifact.md` of the `k12-lesson-plan-creation` skill (anthropics/k12-teacher-skills).